A long-haul truck driver resting at a stop found one guided meditation that worked for him, but most of the others he tried ran too long for his break, and he would prefer some in Spanish. Insight Timer in Claude, available through the Claude marketplace, gives him several ways to narrow things down. Its listing says users can find a teacher they love and hear more from them, so he can ask for other sessions by the person who led the one he liked. Results can also be refined by duration, language, or voice, which covers his short break and his preference for Spanish. When a track suits him and he cannot say why, he can simply ask Claude for "more like this." Whatever he picks plays in Insight Timer.